A solo developer sells a tool that turns construction site reports into weekly summaries. Her profile is created, its ID is copied, and launch is waiting on sign-off, but she has never had a named contact at Anthropic and doesn't know whom to ask.

The sign-off is Enterprise Frontier Safeguards (EFS) approval for her user profile on Claude Platform, where one approved profile covers her whole application because she answered No to the end-user question and holds the key and bucket. Requests for that approval, and follow-ups on a pending one, go to the Anthropic account team. A developer without an account team, as in her case, contacts the Anthropic sales team at https://claude.com/contact-sales. Once the profile is approved, she sends test requests before opening the tool to real traffic.